**Claude made a scatter chart of my grant options. How do I read it?**

On Claude's grant options chart in Claude.ai, each dot is a funding opportunity. Claude folds four spreadsheet columns into three visual properties, position, size and color, so that all the tradeoffs sit on one chart at the same time.

Start with the corners. Long shots cluster in the upper-left, and safe bets gather in the lower-right. The distance between those two corners is where your strategy sits: you are deciding how much of your effort goes toward either end. To look at one grant more closely, click its point, and Claude opens the full profile below the chart.